To recognize an emptied, or cold, cache from logs, two signals can be read together: lines that record cache hits disappear, and queries to the backing database, usually close to absent, start showing up on every request. A fictional inventory service produced this pattern on 2026-03-03. Its `cache_hit` lines fell to zero, and its `sku_stock` queries climbed from almost none to about 1/s on every request. The write-up describing it is INC-2190, a made-up incident stored in the memory-seed/incidents folder of the "Ship Your First Managed Agent" workshop in Anthropic's cwc-workshops GitHub repository.